**I assumed `path_prefix` on List Memories was a plain string match, so I planned to pass `/notes` and catch both `/notes/todo.md` and `/notes-archive/todo.md` in one call. Will that work?**

No, for two reasons. On the Claude API's beta List Memories endpoint (`GET /v1/memory_stores/{memory_store_id}/memories`), the `path_prefix` query parameter must end with `/`, so `/notes` doesn't meet the rule. The prefix also matches whole path segments. With `/notes/` you get `/notes/todo.md`, but `/notes-archive/todo.md` is left out, because `notes-archive` is a different segment from `notes`.

To see both folders of the memory store, make one call with `path_prefix=/notes/` and another with `path_prefix=/notes-archive/`, or omit `path_prefix` to list the entire store. Keep secrets and personally identifiable information out of the prefix, since it appears in request URLs.